Two kinds of gap are kept apart in the trend drawn from pulse day records, the per-site daily rows that `morning-plant-pulse` stores in Anthropic's claude-for-manufacturing plugin. One arises when a record exists but its inputs did not cover the whole production day, which is flagged `data_complete: false`. The other arises when a day in the window has no record at all. For that second situation the contract has the reader show a gap labelled "no run for this day".